When an operator's performance question involves margin or stock, the merchant agent in Anthropic's anthropics/commerce-agents repository is to read `get_pricing_context` and `get_listing`. When it involves what a campaign spent or the revenue it brought in, the tool is `get_campaign_performance`. These separate reads are necessary because the headline snapshot from `get_business_snapshot` omits those figures, as the agent's `performance-insights` skill points out.